`DISABLE_TELEMETRY`, the variable that turns off Claude Code's operational telemetry to Anthropic, is needed in one particular setup: an organization that uses customer-managed encryption keys and also routes Claude Code through a gateway. Sessions in that setup need the variable set. An administrator can deliver it in the `env` block of managed settings, using MDM or a managed settings file in addition to server-managed settings, since some sessions skip the latter.

```json
{
  "env": {
    "DISABLE_TELEMETRY": "1"
  }
}
```